If Claude goes off in Slack group direct messages after an organization limits it to approved channels, that is an expected result. An approved channel shared across a Slack Enterprise Grid might lose Claude as well, while one-to-one direct messages fall outside the procedure entirely. All three points describe the scope of one Claude Tag procedure: turning Claude off by default.